**Q: What kinds of follow-up questions does the discernment-nudge skill ask Claude to write?**

Three kinds. In the discernment-nudge skill from Anthropic's anthropics/skills GitHub repository, the nudge is two or three follow-up prompts placed after an answer, and each prompt should do one of these things:

- Point at a **fact or figure** in the answer and ask how to check it, or how it compares to the user's own data.
- Point at a **reasoning step or assumption** and invite the user to probe it.
- Point at **missing context** that the answer had to guess at.

These line up with the three discernment habits that the skill takes from the AI Fluency framework: checking facts, questioning reasoning and noticing missing context.